# Five mistaken assumptions about swapping an MCP tunnel's certificate option

Replacing a Claude Enterprise MCP tunnel install with a second one is how its certificate option is changed. Each assumption below leads to a faulty plan.

**"The new install is idle until we cut over."**
While the first and second install are both connected, either one can receive any request.

**"Each install has its own allowance."**
Both count toward the tunnel limits. Tunnel clients, which are pods and hosts, are totaled over every install, and the maximum is three. Go past it and one client can be refused.

**"Two default Helm installs can run side by side."**
A default install has two tunnel clients, so two of them would total four. Choose the second install's `gateway.replicaCount` to fit the limit: `1` when it sits beside one default install. Where three clients are already up, lower one install's count and apply the change first.

**"The tunnel exists, so we can skip parts of the setup."**
Follow the Helm setup or the Docker Compose setup from start to end, treating the new deployment as another install of an existing tunnel. Supply the new certificate option and, on Helm, the replica count that you settled on.

**"Added hosts pick up the new option by themselves."**
Docker Compose hosts that you added keep using the first install's certificate authority (CA). After the second install passes the setup page's tool call test, each one has to be removed and then added again from the second install, which takes over as first host. Use the host's own name and directory for both operations.